**Phases of agents, results combined, running in the background**

Imagine an agent asked to go through hundreds of documents. From October 9, 2026, an agent in Claude Managed Agents could respond to many-piece work like this by writing a program, called a workflow, that puts many agents to work in phases and merges their results. The developer does not author the program, and the server runs it in the background as a workflow run. This beta capability is named dynamic workflows.